Oleg's trace collector crashed during a holiday and stayed down. He restarted it, but no spans from the Claude API have come back, and he would like to know how long an outage is tolerated.

The Claude API disables a telemetry destination (a registered OpenTelemetry endpoint) when deliveries keep failing, with no success in between, for longer than a threshold. The destination then shows `state.type` `disabled` and `state.reason.type` `sustained_failure`. One exception applies: if the most recent failed delivery failed with an invalid address, such as a hostname that doesn't exist or an address that isn't publicly routable, the reason is `invalid_address`.

Anthropic configures the threshold, and it is not part of the API contract, so Oleg's runbook shouldn't depend on a particular duration. It should check `state` after an outage, since a disabled destination receives nothing and spans from that period aren't delivered later.